Charges for risk detection reviews in self-hosted Claude Managed Agents come from whoever carries the model calls. When a risk detection check reviews an agent session, the request to Claude Haiku 5.5 travels through your server's inference provider. If you want to know who bills you for session reviews, the answer is that same inference provider.